**Q: Header's there, scope's right, ID looks fine, yet every Claude Enterprise sign-out comes back 400, whoever I target. Where do I look?**

Open the response body and read `error.details.error_code`. The beta Admin API endpoint `POST /v1/organizations/users/{user_id}/sign_out` uses the standard Claude API error shape and has two named 400 codes. `organization_not_enrolled_in_beta` means that the endpoint isn't available to your organization, which fits a failure for every member. `cannot_sign_out_primary_owner` appears when the target is the primary owner, and looks like this:

```json
{
  "type": "error",
  "error": {
    "type": "invalid_request_error",
    "message": "...",
    "details": {
      "error_code": "cannot_sign_out_primary_owner"
    }
  },
  "request_id": "req_018EeWyXxfu5pfWkrYcMdjWG"
}
```

The `error.type` there is `invalid_request_error`, and the specific reason sits in `error_code`.